**I use PowerShell rather than Bash. Does Claude Code's accept edits mode do anything for my commands?**

Yes, when Claude Code's PowerShell tool is enabled. In that case the `acceptEdits` permission mode also auto-approves four cmdlets and their common aliases: `Set-Content`, `Add-Content`, `Clear-Content`, and `Remove-Item`.

The limits match those for file edits. Paths have to be in scope, meaning inside your working directory or `additionalDirectories`, and the protected-path rules still hold. `Remove-Item` additionally goes through a check of its own. One more case can prompt even on an in-scope path: a positional argument that contains a quote character, which you can avoid by using a named parameter such as `-Value`.